**Design note: why the Claude model changes the cache TTL strategy**

Prompt caching on the Claude API has no single read price. Expressed as a multiple of each model's base input price, a cache read costs:

| Models | Read price |
|---|---|
| Claude Fable 5.2, Claude Fable 5.1, Claude Mythos 5.2, Claude Mythos 5.1 | 0.025× |
| Claude Opus 5.6, Claude Opus 5.5, Claude Sonnet 5.6, Claude Sonnet 5.5 | 0.05× |
| Other models | 0.1× |

Consider a service whose users pause between 5 and 60 minutes. The usual answer is the 1-hour TTL (time to live), bought with a 2× write. On the first row of the table a second design becomes attractive: keep the default 5-minute TTL and renew the entry during idle time with keep-alives, meaning repeats of the last request with `max_tokens: 0`. At 0.025× each renewal is nearly free, and a miss is expensive by comparison with a hit. For Claude Fable 5.2 / 5.1 and Claude Mythos 5.2 / 5.1 the keep-alive therefore usually costs less than the 1-hour TTL, except where pauses regularly come close to an hour.

The request type limits this design. A call that uses structured outputs through `output_config.format`, or one that runs inside a Message Batches request, cannot be turned into a `max_tokens: 0` keep-alive. Those workloads use the 1-hour TTL even on the Fable and Mythos models above.

Capacity planning gains something too. On the Claude API, tokens read from the cache are excluded from input-token rate limits for most models, with Haiku 3.5 as the documented exception. An entry that survives a pause can thus raise effective throughput in addition to lowering the bill.